A person editing Claude Tag by hand changes a channel's reply mode (`reply_mode`) without trouble, yet is refused on whether Claude is on (`enabled`) and on the guest policy (`guest_policy`). Edits to `instructions` or `model` succeed only in Slack on a group direct message. The environment (`environment_id`) accepts a change only to start or stop using a self-hosted runner pool. This pattern holds on channels, group direct messages, workspaces, and the Slack defaults, and it means that Claude Tag read-only mode is on. The related Claude Tag API is a beta for Claude Enterprise organizations only.